People who want to put questions about their business to Claude, and have the answers come directly from the data they keep in their planning platform, can use a plugin in the Claude marketplace for that purpose. It connects to a product that calls itself "the AI-native business planning platform." That product is Abacum, and its plugin page is claude.com/marketplace/plugins/abacum-ai.